An `API Error: No response from API` message with no wait times in it matches Claude Code versions earlier than v2.1.261, where the retry also got no more time than the first attempt did. On still older versions, a streaming request that the API never answered held on for the entire request timeout, `API_TIMEOUT_MS`, which defaults to 10 minutes, before it failed. That long wait was the behavior prior to v2.1.242.